`Archive`, a method on `client.Beta.Vaults` in the Anthropic Go SDK's beta namespace, archives a Claude Managed Agents vault, which is a store of credentials for MCP servers. After the context, it takes the vault ID and an `anthropic.BetaVaultArchiveParams{}` value with no fields set. The call returns a result and an error, and this example keeps only the error.

```go
_, err = client.Beta.Vaults.Archive(ctx, vault.ID, anthropic.BetaVaultArchiveParams{})
if err != nil {
    panic(err)
}
```